Marisol runs a small bakery and keeps copying Claude's replies into text files by hand, then dragging cake photos around her desktop one at a time. She has already connected the Filesystem Server to Claude Desktop. This is a local Model Context Protocol (MCP) server, a program on her computer that gives Claude file tools for the folders she allowed, here Desktop and Downloads.

She needs no commands, only ordinary sentences. "Can you write a poem and save it to my desktop?" leads Claude to compose one and create a new text file there. "What work-related files are in my downloads folder?" has Claude scan Downloads and pick out the work documents. "Please organize all images on my desktop into a new folder called 'Images'" has Claude make that folder and move the image files into it. Claude asks for her approval before each file operation.